The server-assigned `event.id` identifies a message sent to a Claude Managed Agents session. An app that renders the message optimistically, meaning it shows the text locally before any confirmation, has to connect that local copy to the ID on its own. How it does so is application-specific. One typical approach uses the return value of `events.send()`. The other relies on FIFO (first in, first out) ordering, matching local messages to events in the order they were sent.